# Worked example: three colleagues share a task with Claude Tag in a Slack group DM

Priya, Tom and Ines are preparing a pricing page change. Priya starts a Slack group DM, a direct message among several people, and adds Claude as one of its members along with the other two. All three fall within the admin's choice of who can use Claude, which governs group DMs just as it governs channels.

Priya writes:

```text
@Claude draft a rollout checklist for the pricing page change.
```

Claude answers in a thread under her message.

Tom expects Claude to use a connection he has seen working in his team's channel. An admin attached that connection to that one channel, so it doesn't apply here. What Claude has in the group DM are the connections, instructions, and repositories an admin set for the workspace and the organization.

Ines has a useful connector on her claude.ai account, and their organization has personal connectors in channels turned on. She asks for a task that needs it and allows the use, so Claude can work with her connector for that task. When Tom makes a request later, it doesn't use Ines's connector, since only her own requests do.

Priya then sets up a routine in the group DM. Its output posts in that group DM and nowhere else. When she asks Claude to share the finished checklist in the team channel, Claude can't do it, because it can't post, reply, or react outside the group DM.